**Verification prompts for computer use: per step and per batch**

Computer use on the Claude API has two screenshot-checking prompts. Supported models such as Claude Opus 5.5 sometimes act as if an action succeeded without checking, and the per-step prompt counters this:

```
After each step, take a screenshot and carefully evaluate if you have achieved the right outcome. State in one sentence what the screenshot shows and whether the step succeeded. If it didn't, try again. Only when you confirm a step was executed correctly should you move on to the next one.
```

The second goes in the system prompt and asks that every batch action (several calls in one turn) finish with a screenshot.